**Compaction inherits the request's `thinking`**

Compaction in the Claude API makes a summary call, and that call has no thinking setting of its own. It uses the `thinking` value of the request and stays within the request's `max_tokens`. The rule covers both forms of the feature: the `compaction` field, for compaction on demand, and the `compact_20260112` edit, for compaction at a token threshold.